**A long-running team lead on an older version**

Wen leaves a Claude Code session open for weeks. It coordinates several helper sessions, each in its own split pane. That session still runs version 2.1.340, and Wen wants to know whether it can stay up through the spring.

This setup is an agent team: the coordinating session is the lead, and the helpers are split-pane teammates. Claude Code 2.1.359 (January 5, 2027) announced that from March 2, 2027, new split-pane teammates refuse messages from a lead still on 2.1.323 to 2.1.347. Wen's 2.1.340 falls inside that range.

There are two remedies. Wen can restart the lead, or run this command in it:

```
/config teammateMode=in-process
```

The refusal concerns new split-pane teammates and leads in that version range.